A weather-simulation agent at a sailing-route startup uses few tokens but runs for hours. Its computed cost barely moves, so the spending cap on each session rarely reflects the long runs.

That follows from a default. On a self-hosted Claude Managed Agents server, `pricing.session_runtime_per_hour` is `"0"`, which prices running time at nothing. The setting is the price in US dollars per hour that a session runs, and the server includes it when computing a session's cost for session budgets. To charge two dollars an hour, the developer writes:

```yaml
pricing:
  session_runtime_per_hour: "2"
```

The quotes are needed, as they are for every price in the settings file. The corresponding environment variable is `CMA_PRICING__SESSION_RUNTIME_PER_HOUR`. After an edit to the file, the servers must be restarted and checked.